Which of a furniture maker's repositories can an agent take over? The product-photo repository stores its images with Git LFS, the configurator is normally cloned over SSH, the old pricing URL forwards to a new name, and the shipping tool lives two groups deep in GitLab.

Each one meets a fixed limit of self-hosted Claude Managed Agents:

- **Git LFS:** The server doesn't support it, which affects the photo repository.
- **SSH:** This isn't supported either, so the configurator's SSH address can't be used.
- **Redirects:** The server refuses them, including the one left by a rename. The pricing repository needs its current URL.
- **URL shape:** A repository URL has exactly one owner and one repository name, so a repository in a GitLab subgroup, like the shipping tool, is out.

Listing the hosts in `git.allowed_hostnames` is still required, but it lifts none of these limits.